**Worked example: reviewing the design of a security operations system**

Anthropic's post "Multi-agent coordination patterns: Five approaches and when to use them" (April 10, 2026) uses an illustrative security operations system to explain the message bus, a pattern in which agents publish and subscribe to events. A triage agent classifies alerts, investigation agents examine them, and findings flow to a response coordination agent. Three checks test whether the message bus is the right choice over shared state, where agents coordinate through a store that all can read and write.

**Check 1: What drives the work?** Alerts are processed one stage at a time, and every event sets off the next. Agents reacting to events in a pipeline is the post's condition for picking a message bus, which routes events to capable agents efficiently. New agent types can be added as threat categories evolve, so the system also matches the post's summary table entry for Message Bus: an event-driven pipeline with a growing agent ecosystem.

**Check 2: What are the events for?** Here they trigger actions, as when an enrichment request is fulfilled by a context-gathering agent. If the agents were instead publishing in order to share findings rather than to trigger actions, Anthropic's guidance would point to shared state.

**Check 3: Can the system accept a central component?** The bus still depends on a router that decides where events go. Shared state is decentralized, so it removes single points of failure more completely when that is a priority.

Checks 2 and 3 line up with the two table rows for Shared State: collaborative research where agents share discoveries, and systems that require no single point of failure.